**400 error after inserting a system message during a Claude tool call**

*My agent loop on Claude Opus 5.6 injects a `role: "system"` note the moment Claude requests a tool, before I send back the result. Now the Messages API returns 400. What did I break?*

That slot isn't allowed. A system message with content can't sit between an `assistant` `tool_use` block and the `tool_result` answering it, and the API responds with a 400 error for this or any other disallowed position.

Hold the note until the tool finishes, then add it after the `user` message containing the `tool_result`. A content-carrying system message must directly follow a `user` turn, or an `assistant` turn ending in a server tool result, and must then either be last in `messages` or precede an `assistant` turn.